**I'm adding a custom block to a generated file in anthropic-sdk-python. I wanted to label it with a comment saying it's hand-written, but I gather that's not allowed?**

You gathered correctly. The repository's CLAUDE.md has a rule titled "No provenance comments." It tells contributors not to add a comment that marks code as hand-written, and not to add one that mentions Stainless, the name that appears in the `Stainless-Generated-From` trailer on generator commits. The rule also covers existing comments of that kind: when you are already editing a block that contains one, remove it. Your custom block should go in without any such label.